# The Entry README Template in claude-code-playground

The GitHub repository anthropics/claude-code-playground is a collection of Claude Code setups, skills and demos maintained by the Anthropic DevRel team. An item shared there is called an entry, and a template stored at `_template/README.md` sets out the shape of an entry's README.

An author starts by copying the template into the entry's folder under the name README.md. Every section is then filled in, the instructional comments are deleted, and the author works through PREFLIGHT.md before opening a pull request. The repository is not accepting outside contributions yet, and pull requests from outside Anthropic may be closed without review.

Under the entry's name, the README begins with one or two sentences that say what the entry is and why it is being shared. Seven sections follow in this order:

1. What this shows
2. Demo
3. How it was built
4. Run it
5. Notes / limitations
6. Dependencies
7. Third-party notices

The second of these, "Demo", holds visual evidence of the result: a screenshot, a GIF or a short video, or a link to one. Authors are told to keep binary assets small and to link out for anything large.

A footer closes the template and states the entry's status:

> Shared as-is as part of claude-code-playground. Not an official Anthropic product; no support or maintenance is implied. See the root README and LICENSE.